**Q: Which fields describe the device or drug in `intervention_metadata.json`?**

In the clinical-trial-protocol skill from Anthropic's anthropics/healthcare repository, `waypoints/intervention_metadata.json` describes the intervention (the device or drug being studied) with seven fields. The skill's template shows them as follows:

```
"intervention_id": "generated-identifier",
"intervention_type": "device" or "drug",
"intervention_name": "User-provided name",
"intervention_description": "User-provided description",
"indication": "User-provided indication/intended use",
"target_population": "User-provided target population",
"special_considerations": "User-provided considerations (if any)",
```

Claude generates `intervention_id` from the name, and `intervention_type` takes one of two values, "device" or "drug". The remaining five come from what the user supplies. Devices and drugs share the same field names, so a device's intended use goes in `indication`, the same field that holds a drug's indication.